An IP specialist is about to copy patent numbers and quoted claim language from a generated memo into a briefing for management. She asks whether she can trust them as written.

The memo from the `fto-triage` skill, in the ip-legal plugin of Anthropic's claude-for-legal repository, ends with a Citation verification section that says to check first. Every patent number, claim quote, date and prosecution fact must be verified against the authoritative source before anyone relies on it. That means USPTO PatentCenter / PAIR, the EPO register or a national equivalent.

Quoted claim text deserves the closest reading. The memo warns: "Claim quotes are the most common error site — a single word changes the analysis." It also says, "Do not cite a result you cannot open." She therefore opens each patent in the official register and compares the wording before reusing it.